**Got an error ending in `user_location.country: not a country the search provider supports` while creating an agent in Claude Managed Agents. What went wrong?**

The search provider behind `web_search` doesn't support the country you sent, so the API rejected it. `user_location` is the setting on the `web_search` config entry that localizes search results, and it is an object with the same fields as the Messages API `user_location` parameter.

Managed Agents (beta header `managed-agents-2026-04-01`) checks two of its fields. `user_location.country` must be a country the search provider supports, and `user_location.timezone` must be a valid IANA time zone name, such as `America/Los_Angeles`. A Python entry with both fields:

```python
{
    "name": "web_search",
    "user_location": {
        "type": "approximate",
        "country": "US",
        "timezone": "America/Los_Angeles",
    },
}
```